**Who creates the memory folder?**

Claude's first memory call needs a root directory to look at. Python and TypeScript developers who keep memory on local disk can leave that step to the SDK, because its ready-made implementation makes the root before any call arrives. The class is `BetaLocalFilesystemMemoryTool`, a filesystem-backed handler for the Claude API memory tool (`memory_20250818`). Those two SDKs are the ones that include it.